**Showing that a model ties out**

Whether the balance sheet balances and whether cash flow ties to cash are examples of tests that a generated financial model should display. They belong together on a tab called Checks, where the outcome appears as TRUE/FALSE. The two tests are illustrations rather than a complete list. Including this tab is the "Balance checks" convention of xlsx-author, the skill for headless `.xlsx` output in the earnings-reviewer plugin of Anthropic's financial-services GitHub repository.